**How should I rebuild history after a tool call when Claude's reply has thinking blocks?**

*I construct the assistant turn again from the pieces I care about. The Claude API now answers 400: thinking blocks in the latest assistant message cannot be modified. What's the right sequence?*

Stop reconstructing that turn. The fix has two steps, in this order:

1. Send the entire assistant message back exactly as Claude returned it, with its `thinking` or `redacted_thinking` blocks untouched.
2. Append your `tool_result`, the block that reports what the tool produced.

The 400 `invalid_request_error` appears because your application changes the thinking blocks before returning them. Keep the original message and reuse it whole. In the user message that follows, include one `tool_result` for every `tool_use` block and place those results before any text.